Say an operator wants a script to set a limit on one workspace after looking up the rate limits of the whole Claude Console organization. The Rate Limits API handles both the lookup and the setting. If the script should read the IP allowlist too, endpoints that are in beta make that possible. One credential is enough for all of these calls, namely a Console Admin API key.